An eval that runs and prints a score may still be reporting an artifact of its harness. Before tuning a Claude-powered app on it, ask five questions. Could it detect the intended gain? Does the mechanism it scores really take effect? Does the reported figure match a recomputation from per-case results? Were baseline failures graded fairly against correct answers? Which model served the requests, and how does the runner retry? These questions are among the checks that `/claude-api hillclimb`, the iterative eval-improvement workflow, requires to pass ahead of its first round.